**Q: Private-equity plugin in anthropics/financial-services, `portfolio` command: I can run it with no company or file and it asks me, right?**

Yes. The `portfolio` command, which reviews a portfolio company's performance against plan, accepts an argument, and the command file's front matter hints at what to pass:

```
argument-hint: "[company name or path to financial package]"
```

You can give it either the name of the company or a path to its financial package. When a company name or file is provided, the command instructs Claude to use it. When neither is provided, the command instructs Claude to ask you for the portfolio company and its financial data.